**Can I quietly reroute a customer off ZDR and mention it later?**

*Q:* We've decided to drop zero data retention (ZDR) for one end customer on our Claude API platform. Changing the routing takes a minute, so I planned to ship it today and send a note at the end of the week.

*A:* Reverse that order. When a platform stops offering ZDR to an end customer, it tells the customer first. Only afterward does it move their requests from the workspace with ZDR to the workspace with 30-day retention, the one used for all customers without ZDR. Send the notice, then deploy the routing change.